**Q: The chart shows a `gap` on one element. Is the claim dead?**

No. In a civil element chart from the `/claim-chart` skill, part of Anthropic's claude-for-legal Litigation Counsel plugin, `gap` is one of the states given to an element, and the gap list collects elements with thin or no evidence. One of the skill's civil-mode guardrails states that "gap" does not equal "case over." It describes a gap as a lead, and it names three things that can close one: discovery, a declaration, or an expert report. The skill describes the chart's role in one line: "The chart shows where to dig."